A turn in Claude Code can end normally even though the connection dropped, the stream stalled or the server returned an error, provided Claude's response was already finished when it happened. The full response is preserved and nothing is re-sent. This late failure is one of the cases that Claude Code's automatic retry mechanism leaves out.